Twenty-eight days is the window for the per-customer figures that a Claude Platform OAuth app owner (beta) sees listed in the Claude Console. For a shorter or longer period, click the customer's profile, whose view offers the last 7, 28 or 90 days. Expect a lag: the refresh happens roughly hourly, and a given request may need a few hours to show up. The listed figures are **Requests**, **Tokens** and **Your spend**, and the place to find them is the User profiles page.